**Q: I pasted `/claude-api latency-optimize` into my shell and got nowhere. Is it an SDK method or an API endpoint instead?**

Neither, and your shell is the wrong place for it. The command is part of the Claude API skill, and you run it inside Claude Code. Open Claude Code and enter it there:

```
/claude-api latency-optimize
```

Latency is the time a model takes to process a prompt and generate its output. This command measures where your application waits for the Claude API, and it tests changes that shorten the wait without lowering output quality. The Claude API skill is described at https://platform.claude.com/docs/en/agents-and-tools/agent-skills/claude-api-skill.